**Decision Guide: Does A1 Lane Reach Your Destinations?**

A1 Lane, found in the Claude marketplace at claude.com/marketplace/plugins/a1-lane, is a plugin that drafts, schedules and publishes social posts and videos and gives a delivery receipt for each destination. Whether it suits you depends on where you post. The statuses below come from the plugin's marketplace listing.

**If you post to YouTube, X, Pinterest, Threads, Bluesky, Mastodon, Discord or Telegram:** the listing says that A1 Lane works with all eight and attaches no condition to them.

**If you post to Instagram:** check your account type, because the listing names professional accounts.

**If you post to Facebook:** the supported destination is a Facebook Page that you manage.

**If you post to LinkedIn:** the listing covers personal profiles and labels that support "limited."

**If you post to TikTok:** the listing describes it as in review, and it is not among the services listed as working.

**If you post to Tumblr:** it belongs to a second group of services that A1 Lane also connects for posting from AI, and it carries no label.

**If you post to Slack or Pixelfed:** both are in that second group, and both are marked "limited."

**If you post to DEV:** A1 Lane connects it for posting from AI as well, with the label "unofficial."